**Isn't an assistant timestamp the point where Claude began answering?**

*I labeled a column "reply started" using the assistant message's `created_at` from the Compliance API. A teammate says the label is wrong.*

Your teammate is right. In the response from Get chat messages, the Compliance API endpoint that returns one claude.ai chat for Claude Enterprise organizations, `created_at` means something different for each role. On a message with `role` set to `assistant`, it records when Claude finished generating the message. On a message with `role` set to `user`, it records when the person sent the message.

So "reply finished" is the accurate label for assistant rows, and "sent" fits user rows. The same field also sets the sort order of the `chat_messages` array, so assistant messages are placed by their completion time.